**`created_by`, `principal` and `scope`**

`created_by`, `principal` and `scope` are the three nested objects in the example response of the Claude API's beta Revoke API Key endpoint, `POST /v1/organizations/api_keys/{api_key_id}/revoke`. Each has its own `type`: `"user"`, `"user_actor"` and `"workspace"` respectively. The ID field differs as well, being `id`, `user_id` and `workspace_id` in the same order. This excerpt shows all three:

```json
{
  "created_by": {
    "id": "user_01WxYzAbCdEfGhJkMnPqRsTu",
    "type": "user"
  },
  "principal": {
    "type": "user_actor",
    "user_id": "user_01WxYzAbCdEfGhJkMnPqRsTu"
  },
  "scope": {
    "type": "workspace",
    "workspace_id": "wrkspc_01AbCdEfGhJkLmNpQrStUvWx"
  }
}
```